**Q: People keep asking me what `fx_ok2` means when they open my eval report from the claude-api skill. I named the metric in a hurry. What's the fix?**

Give the metric a `label`. In the full eval report viewer, the metric panel above the Eval table should read cleanly without anyone explaining it, and a cryptic id like `fx_ok2` needs a `label` to meet that bar. Report problems like this one are fixed in `_state.json` or in the runner's `grade` output. After the edit, rebuild the report from `.claude/hillclimb/<flow>/` so the change appears, then reopen `report.html` and read the panel as someone new to the project would.